Backend developer Ravi is debugging a remote MCP (Model Context Protocol) server that he reaches through its Server Card, the JSON document describing its URL and headers. He wants to add a tracing header that the card never mentions. He also wants to override a header that the card builds from a template, without editing the card.

The `--header` flag of the MCP Inspector CLI handles both when used with `--server-card`. A header that the card doesn't declare is still sent. A header with the same name as one that the card fixes replaces it, and that header's template variables are then not asked for, so Ravi needs no `--card-var` for them.

```bash
mcp-inspector --cli --server-card https://example.com/mcp/server-card \
  --header "X-Trace-Id: debug-42" --method tools/list
```

`X-Trace-Id` is Ravi's own header name in this example.